Sorting the nine APIs of the Claude API by status gives a group of six and a group of three. Messages, Message Batches, Token Counting, Models, Files and Skills are not among the beta APIs. Agents, Sessions and Environments carry beta status. A developer who wants to use beta features accesses them with beta headers.